# Comparing `BetaAPIKeyType` and `BetaAPIKeyCreatedBy` in the Claude API

The API keys resource of the Claude API's beta organization API defines two data types whose values overlap. One describes a key, and the other describes the actor that created an object.

| | `BetaAPIKeyType` | `BetaAPIKeyCreatedBy` |
|---|---|---|
| Describes | The type of an API key | The actor that created the object |
| Shape | One of four string values | An object with the fields `type` and `id` |
| Type values | `"legacy_admin"`, `"legacy_workspace"`, `"service_account"`, `"user"` | `"service_account"`, `"user"` |

`BetaAPIKeyType` is a single value. An API key's type is `"legacy_admin"`, `"legacy_workspace"`, `"service_account"` or `"user"`.

`BetaAPIKeyCreatedBy` carries two pieces of information. Its `type` field gives the kind of actor that created the object, and its `id` field is a string holding that actor's ID. With a placeholder for the ID, an object for a user looks like this:

```json
{
  "type": "user",
  "id": "<ID of the actor>"
}
```

The strings `"service_account"` and `"user"` occur in both definitions, so their meaning depends on where they appear. As a `BetaAPIKeyType`, `"user"` labels the key. In the `type` field of `BetaAPIKeyCreatedBy`, it labels the creator. The two values that begin with `legacy_` belong to `BetaAPIKeyType` only.

Both types are defined on the same resource as List API Keys, which is called with `GET /v1/organizations/api_keys`.